**We only use the beta message types. Does the per-role split skip us?** Planning our move to the Anthropic SDK versions for API version `2026-10-21`.

It applies to you too. In earlier SDK versions, `MessageParam` was one type covering every role. The new versions give each role its own type: `UserMessageParam`, `AssistantMessageParam` and `SystemMessageParam`. `BetaMessageParam` is divided the same way, into `BetaUserMessageParam`, `BetaAssistantMessageParam` and `BetaSystemMessageParam`. In Python v2, TypeScript v1 and C# v13, the old name is now a union of its three role types. The split changes how your code names and builds messages. The requests that the SDK sends keep the same fields and values as before.